**Which object creates the spans for Claude API requests?**

Something in your application has to create OpenTelemetry spans (the records of individual operations in a trace) and pass them along to your exporter. That job belongs to the tracer provider. Your application registers one, and the Anthropic SDK then uses it, which is why a call such as `client.messages.create(...)` in Python reads the same with tracing as it did without. Put the registration ahead of the earliest SDK call that should appear in your traces.